**How do other companies usually carve up their workspaces?**

*Blank slate here. Everything we do with the Claude API runs in one place, and I'd like to know the typical patterns before inventing my own.*

A workspace on Claude Platform separates API usage inside an organization while billing and administration stay centralized. Three patterns are common:

1. **By environment:** one workspace each for development, staging, and production.
2. **By team or department:** workspaces assigned to groups such as engineering, data science, or support, for cost allocation and access control.
3. **By project or product:** a workspace for each one, so usage and costs are tracked separately.

Team-based designs rely on workspace roles and API keys, which work differently on Claude Models on Google Cloud (Anthropic managed) and Claude Platform on AWS.